**What are my options for the spend cap on a Managed Agents session that already has one?**

UpdateSession (`POST /v1/sessions/{session_id}`) in Claude Managed Agents gives you two: change the `budget` or remove it.

A change can go higher or lower, provided the new value exceeds the list cost that the session has already consumed. Amounts are in cents ("500" is $5). If a session has consumed $3, "500" qualifies, while "300" does not, because it only equals the consumed cost.

Removal means sending `null`:

```json
{"budget": null}
```

That step is one-way. A budget can never be added after creation, so the removed cap cannot be put back on that session; raise it instead if you still want a limit. The endpoint is beta and requires `anthropic-beta: managed-agents-2026-04-01`.